A platform engineer's team has a lint script configured as a Claude Code hook. It sometimes takes a while, and he has it write to a temp file so that his TypeScript Agent SDK app can tail the output.

Two stream messages replace the temp file. `SDKHookStartedMessage` (`type: "system"`, `subtype: "hook_started"`) is emitted when a hook begins executing. `SDKHookProgressMessage` (`type: "system"`, `subtype: "hook_progress"`) is emitted while it is running. Both carry `hook_id`, `hook_name` and `hook_event`, and the progress message adds the strings `stdout`, `stderr` and `output`.

```typescript
import { query } from "@anthropic-ai/claude-agent-sdk";

for await (const message of query({ prompt: "Fix the failing lint rule" })) {
  if (message.type !== "system") continue;
  if (message.subtype === "hook_started") console.log(message.hook_name, message.hook_event);
  if (message.subtype === "hook_progress") console.log(message.hook_id, message.stdout, message.stderr);
}
```

He uses `hook_id` to group progress lines under the hook that produced them.